**A text block after `tool_result` blocks**

A text block appended after the `tool_result` blocks in a user message is the cache-preserving way to give a per-turn reminder on the Claude API without a beta header. It replaces the pattern of injecting a reminder and deleting it on the next request. The block is never removed, and earlier copies stay in the transcript, so the cached message history remains unchanged.

```json
{"type": "text", "text": "Reminder: run the tests before finishing."}
```